**I set `workflows` to enabled. Is my fan-out agent's config finished?**

*It's a Claude Managed Agents coordinator that processes batches of invoices through subagents, sometimes several hundred per request.*

One piece may be missing: a line in the `system` prompt that says when to start a workflow run. In Claude Managed Agents (beta), an agent that delegates independent pieces of work should have dynamic workflows together with that instruction. A run handles work with many pieces, such as hundreds of documents, better than a roster (the list of subagents that the coordinator can call). The relevant arguments to `client.beta.agents.create` in Python:

```python
system="Delegate small batches to copies of yourself. "
       "When a request covers hundreds of invoices, start a workflow run.",
multiagent={"type": "multiagent_20261001",
            "subagents": {"type": "enabled", "predefined_agents": [{"type": "self"}]},
            "workflows": {"type": "enabled"}},
```